**The "use consistent terminology" guideline for Agent Skills**

"Use consistent terminology" is a content guideline for Agent Skills on Claude Platform: choose a single term for each concept and keep it for the whole Skill. The reason is that consistency helps Claude parse the instructions and follow them. Three examples show it in practice:

| Always write | Do not mix in |
|---|---|
| "API endpoint" | "URL," "API route," "path" |
| "field" | "box," "element," "control" |
| "extract" | "pull," "get," "retrieve" |

A Skill here means the instructions in `SKILL.md` and its reference files, which Claude reads as needed.